**Q: Halfway through one long Claude API conversation I lowered the top-level effort from `high` to `medium` and logged the cost before and after. Are those numbers usable?**

I'd throw them out. Effort is the setting that governs how much thinking, tool calling, and self-verification Claude does, and changing its top-level value partway through a session invalidates the prompt cache. Your before-and-after figures therefore mix the effect of the effort level with the effect of the lost cache, which distorts the comparison.

Rerun the test with one effort level per session: a session that stays at `high` from start to finish, and a separate one that stays at `medium`. Feed both the same sample of your own traffic, then compare score and cost.